An interior design app still runs its room planner on `claude-opus-4-6` and its color-name suggester on `claude-sonnet-4-6`, with upgrades planned. Before wrapping all Claude requests in shared timing code, the developer checks that both the current and the future models qualify.

The wrapping is done with Anthropic SDK middleware, a hook that runs before a request is sent and after the response is received. Among the Opus, Sonnet and Haiku models, it supports:

- Opus: `claude-opus-5-6`, `claude-opus-5-5`, `claude-opus-5`, `claude-opus-4-8`, `claude-opus-4-7`, `claude-opus-4-6`, `claude-opus-4-5-20251101`
- Sonnet: `claude-sonnet-5-6`, `claude-sonnet-5-5`, `claude-sonnet-5`, `claude-sonnet-4-6`
- Haiku: `claude-haiku-5-5`, `claude-haiku-4-5-20251001`

Both of the app's models appear, as do newer ones such as `claude-opus-5-6` and `claude-sonnet-5-6`. The developer can register the timing function at client creation, for example with `Anthropic(middleware=[timing_middleware])` in Python.